**Decision Guide: Whether Motion Creative Analytics Fits a Marketing Task**

Motion Creative Analytics is a plugin in the Claude marketplace. The questions below match common tasks against what Motion says it does.

*Is the advertising on Meta?* The plugin connects Claude to Meta ad data, and its stated focus is Meta ad creative together with competitor ad libraries.

*Is the question about which ads are winning or fading?* Motion says the plugin analyzes creative performance across campaigns, bringing up top performers, identifying declining creatives, and helping users see what works and why.

*Is the goal to decide what to make next?* Motion aims the plugin at marketers and says it helps them reach faster, data-driven decisions about what to create next.

*Is the need to look at other brands?* Motion says users can research competitor ad libraries for trends and inspiration.

*What can Claude call once the plugin is added?* It offers 14 tools: get_auth_context, get_creative_insights, get_creative_summary, get_creative_transcript, get_demographic_breakdown, get_reports, get_glossary_values, get_workspace_brand, get_workspace_competitors, search_brands, get_brand_by_domain, get_inspo_brand_context, get_inspo_creatives and submit_feedback.

A marketer running Meta campaigns who wants performance analysis, competitor research or both is the user Motion describes for this plugin.